A crowdfunding site's config-audit agent skips any file it can't open. When Claude Fable 5.1 requests three paths and one doesn't exist, the Python harness sends back two results and says nothing about the third.

In a Claude Fable 5.1 agent loop on the Claude API, a failed tool call is still answered with its own `tool_result` block. The block carries the call's id in `tool_use_id`, describes the problem in `content`, and sets `is_error` to `True`:

```python
tool_results.append(
    {
        "type": "tool_result",
        "tool_use_id": block.id,
        "content": f"File not found: {path}",
        "is_error": True,
    }
)
```

Here `block` is the `tool_use` block from `response.content`, and `path` is the argument read from `block.input`. The error block joins the two successful results in the same list, and that list is sent as one user message.